Older usage in the Claude API's legacy Messages usage report, `GET /v1/organizations/usage_report/messages`, may carry a label assigned before requests were classified by each model's own long-context boundary. Such stored usage can keep its earlier value until it expires, whichever `bucket_width` time granularity is requested, and the amounts billed do not change. For a model whose boundary the report cannot determine, 200k serves as the dividing line. Both caveats concern the `context_window` field, whose values are `"0-200k"` and `"200k-1M"`.